**Q: I ran one case ahead of a pricey eval pass and it was far slower than usual. Launch anyway and hope it clears up?**

Hold the round. That single run is a canary, a gate used in eval hill-climbing on a Claude app before any unattended or expensive pass. You compare its error and latency profile with the baseline's, and a degraded profile means waiting instead of burning the round.

The canary is one of three pre-pass gates. The others are the premise probe, which confirms on one case that a changed config setting such as `effort` is accepted, and the resolved-scope printout, which is checked against the approved plan. Each costs at most one case, whereas the full pass costs all of them.